The Claude in Chrome extension was the way to let Claude use the web in Claude Cowork until Anthropic announced the built-in browser on August 26, 2026. Using the extension meant giving Claude access to the user's own browser. Anthropic explained the addition of a separate browser by noting that "a lot of web tasks don't need your browser, just a browser."